**Worked example: scopes for a Zoom Whiteboard integration**

Suppose an integration creates a whiteboard, shares it, updates its basic information and later reads its session activity. The Zoom plugin for Claude, in Anthropic's knowledge-work-plugins repository, has a granular OAuth scopes reference that gives the scope strings for each Zoom API endpoint. The developer can work through three Whiteboard categories: Document, Collaborator and Archiving.

*Document.* Creation is listed with one scope only, `whiteboard:write:whiteboard`, which has no suffix. Updating basic information is also listed with one scope only, but it carries the suffix: `whiteboard:update:whiteboard:admin`. If the integration later needs to get, list or delete whiteboards, the scopes are `whiteboard:read:whiteboard`, `whiteboard:read:list_whiteboards` and `whiteboard:delete:whiteboard`, and each of those three has an `:admin` variant too.

*Collaborator.* No unsuffixed option is listed here. Sharing to new users or team chat channels takes `whiteboard:write:collaborator:admin`. The other three endpoints take `whiteboard:read:list_collaborators:admin` (get), `whiteboard:update:collaborator:admin` (update) and `whiteboard:delete:collaborator:admin` (remove).

*Archiving.* Sessions are listed with `whiteboard:read:list_sessions`, session activities with `whiteboard:read:session`, and an activity file is downloaded with `whiteboard:read:archived_file`. All three also appear with `:admin`.

Taking the unsuffixed form wherever one is listed, the original tasks produce this list:

```
whiteboard:write:whiteboard
whiteboard:write:collaborator:admin
whiteboard:update:whiteboard:admin
whiteboard:read:list_sessions
whiteboard:read:session
whiteboard:read:archived_file
```

The result mixes forms, because creation is listed only without a suffix while sharing and updating are listed only with `:admin`.